A web developer at a real-estate firm is embedding Zoom calls in a listings site on version 3 of the browser SDK and asks what setup has to happen before a visitor can join.

According to the SDK Upgrade Guide in the partner-built Zoom plugin from Anthropic's knowledge-work-plugins repository, Meeting SDK Web 3.x has new initialization requirements. The code imports `ZoomMtgEmbedded` from `@zoom/meetingsdk/embedded`, creates a client with `ZoomMtgEmbedded.createClient()`, and must call `client.init()` before joining:

```javascript
// Now requires explicit preload
import ZoomMtgEmbedded from '@zoom/meetingsdk/embedded';

const client = ZoomMtgEmbedded.createClient();

// Must init before join
await client.init({
  zoomAppRoot: document.getElementById('root'),
  language: 'en-US'
});
```

In the guide's example, `zoomAppRoot` is set to the page element with the id `root` and `language` is `'en-US'`. The order is the requirement: the awaited `client.init()` call comes first, and joining comes after it.